Anthropic's prompt evaluations course is a set of nine lessons kept in the `prompt_evaluations` folder of the anthropics/courses repository on GitHub. Prompt evaluations, or evals, measure the quality of prompts, and the course teaches how to write them for production use. Anthropic calls the course "comprehensive" and says that across its nine lessons learners pick up everything they need to implement evaluations successfully in their workflows with the Anthropic API.